The saas-msa-review skill in Anthropic's claude-for-legal repository sets an order for redline edits, defaulting to the smallest change that achieves the playbook position. Claude is to replace a word before a phrase ("twelve (12)" → "twenty-four (24)"), replace a phrase before a sentence, restructure a subclause before replacing the sentence, and replace a sentence before replacing the clause. A whole clause is replaced only when the counterparty's version is so far from the team's position that surgical edits would be harder to read than a fresh draft, and the transmittal should then say so.